**The `connector_request_blocks` endpoints**

`GET /v1/organizations/connector_request_blocks` and `GET /v1/organizations/connector_request_blocks/{directory_connector_id}` return the connectors that an organization has blocked from requests. They are read endpoints of the Admin API's Connectors API, which is in beta for Claude Enterprise organizations and unavailable when HIPAA readiness is enabled. While the Compliance API is on, a Compliance Access Key with `read:compliance_org_data` can call them:

```bash
curl --fail-with-body -sS \
  "https://api.anthropic.com/v1/organizations/connector_request_blocks" \
  -H "x-api-key: $ANTHROPIC_COMPLIANCE_ACCESS_KEY" \
  -H "anthropic-version: 2026-10-21" \
  -H "anthropic-beta: ce-connectors-2026-09-16"
```